# Review of a nightly run: one loop, four kinds of failure

A job used a parent-organization key to call the Compliance API's `GET /v1/compliance/organizations/{organization_id}/security_posture` once per organization. It retried every failure immediately. This is what the log showed and how each case should be handled.

**404 `not_found_error` on two IDs.** The job's list included the parent organization and a Claude Console organization. Both are 404 causes. Others are a value that is not a UUID, an unknown or deleted organization, one under another parent, one outside a single-organization key's coverage, one not on Claude Enterprise, a Security posture page that is turned off, an organization that the endpoint does not serve, and an availability check that could not be made. Only for the last is a later request said to be able to succeed. The bodies were identical, so the causes had to be worked out from the IDs.

**429 `rate_limit_error` midway.** Two limits apply: the one shared across the Compliance API and a lower one belonging to this endpoint. The `error.message` identifies the limit that was used up, and the job must pause for `retry-after`.

**503 `overloaded_error` with `posture_evaluation_failed`.** This value in `error.details.error_code` means the endpoint could not produce the result. The correct sequence is to wait for `retry-after` and try again. If the same organization fails this way on later runs, one message to Anthropic support is the next step.

**504 `timeout_error`.** This is a temporary failure, handled with exponential backoff. A 503 that has no `error_code` gets the same treatment.

**Changes made.** The two ineligible IDs were removed, immediate retries of 404s were dropped, and the job now branches on status and `error_code`.